**Q: Someone told me Anthropic compares the Model Context Protocol to a phone charger port. Did I hear that correctly?**

Yes. Anthropic describes the Model Context Protocol (MCP) as "USB-C for LLMs", where LLMs are large language models. The comparison rests on how device cables changed. Before USB-C, each gadget had its own: Lightning for iPhone, micro-USB for Android and proprietary connectors for cameras. USB-C provides one universal connector for phones, laptops and other devices, and connectivity became seamless as more devices adopted it. MCP plays the matching role for AI integrations by providing a universal format through which LLMs connect with external systems.